**Q: Our Owner already revoked a mystery CA from our MCP tunnel in Claude Enterprise. Case closed?**

Not if the certificate authority (CA) remains unexplained. Revoking it doesn't end the matter.

When nobody can account for a CA listed under **Certificates** on the tunnel's page in claude.ai, you and an Owner follow the procedure for revoking an unused certificate. That procedure begins by ruling out an old CA that one of your installs still serves.

If the CA is still unexplained after that check, also carry out the response for a compromised MCP tunnel. This applies even though your Owner has already revoked the CA. Keep in mind that a setup token's holder can add a CA to the tunnel until that token is revoked or expires.